**Q: I'm brand new to working with Claude and keep seeing a setting called "temperature." Does it set how long the reply is?**

Temperature is about randomness, not length. It controls how random the model's output generation is. That is the definition recorded in the evaluation output of the Claude Cookbook's "Retrieval augmented generation" guide, published July 2, 2024. In that run Claude 3 Haiku generated the answers and Claude 3.5 Sonnet judged them, and both the reference answer and the generated answer described temperature as controlling randomness.

For capping length, the same evaluation output points to a different request parameter, `max_tokens`. Setting `"max_tokens": 1`, for example, limits Claude's response to a single token.